# Troubleshooting: missing fields and rows in Get Skill Usage

These entries cover `GET https://api.anthropic.com/v1/organizations/analytics/skills` in the Claude API.

**The call does not work for my organization or key.** Confirm both requirements: a Claude Enterprise plan and an API key with the `read:analytics` scope.

**Rows have no `user_id`, `product` or `rbac_group_id`.** Each of these fields appears only when the request grouped by that dimension, for example with `group_by[]=user_id`. The field `rbac_group_name` comes alongside `rbac_group_id` when name resolution is available. It is null for a deleted or unresolvable RBAC (role-based access control) group, and `rbac_group_id` remains the stable key.

**Some skills are absent from the results.** The 200 response has two top-level fields, `data` and `next_page`. If `next_page` holds a cursor instead of null, the `data` array is only one page and more rows remain.

**A skill has an opaque name and no readable label.** A row identifies its skill with `skill_name`, `skill_display_name`, `plugin_id` and `share_status`, and the last three can be null. For a member's own skill (private or personal-plugin), `skill_display_name` is null unless the owner used it from Claude Code or Cowork in the requested period. Other null cases include Anthropic-provided plugin skills, organization skills whose names can no longer be found, and organizations without display-name resolution enabled.

**My parser fails on `chat_cowork_unified_metrics`.** The object is omitted where Chat and Cowork unified (Cowork's features inside claude.ai chat) is not available. When it is present, its counts are nested in two parts: `chat` holds `distinct_conversation_skill_used_count`, and `sessions` holds `distinct_session_skill_used_count`.